**Why retrieval accuracy can drop after a document is split**

Retrieval from a vector database can be less accurate when the stored pieces of text lack information about their origin. A piece taken from the middle of a report does not show which document it belongs to or how it connects to the other parts. This gap is a side effect of standard chunking, the ordinary practice of cutting a document into chunks for a RAG (retrieval-augmented generation) pipeline. It is the problem that contextual retrieval with Claude sets out to solve.